**Q: macOS is POSIX, so I assume my MacBook's filesystem behaves like any other for memory stores on a self-hosted Claude Managed Agents worker. Any catch?**

There is a catch with letter case. macOS volumes are case-insensitive by default, so two memory paths that differ only in case collide there. If a store held both `todo.md` and `TODO.md`, for example, the two paths would collide when the worker put them on such a volume.

For this reason Anthropic recommends a case-sensitive filesystem for workers that mount memory stores. That is a recommendation, while the POSIX filesystem itself is a requirement. Memory stores in self-hosted sandboxes are in beta on the Claude API.